**Reading the `Ops Agent` toolset definition**

`Ops Agent` below is a Claude Managed Agents definition on `claude-opus-5-6` whose `agent_toolset_20260401` entry treats the built-in tools in three ways. `bash` is under `always_ask`, so its calls wait for approval. `web_fetch` and `web_search` are disabled. The rest inherit `auto` from `default_config`, meaning that the server evaluates each of their calls.

```json
{
  "name": "Ops Agent",
  "model": "claude-opus-5-6",
  "tools": [{
    "type": "agent_toolset_20260401",
    "default_config": {"permission_policy": {"type": "auto"}},
    "configs": [
      {"name": "bash", "permission_policy": {"type": "always_ask"}},
      {"name": "web_fetch", "enabled": false},
      {"name": "web_search", "enabled": false}
    ]
  }]
}
```